# Troubleshooting: an imported detail is missing from Claude's legacy memory

**Applies to:** the legacy memory experience in the Claude apps. You have it if Memory appears under Settings > Capabilities, or if the updated Settings layout shows a Generate memory from chat history setting. Memory imports run on the web and Claude Desktop, and they aren't currently available for Enterprise plans on legacy memory.

**Symptom:** You pasted memories from another AI provider into Claude's import flow and clicked "Add to memory," but something you expected isn't in Claude's memory.

**Check first:** On legacy memory, the updated memory appears within 24 hours of a completed import, so allow that time to pass.

**Possible cause 1: the detail has nothing to do with work.** Claude's memory concentrates on work-related topics by design, which is meant to make Claude a more effective collaborator. Imported personal details outside of work may therefore not be retained.

**Possible cause 2: the import didn't take everything in.** Importing memory is an experimental feature that is still in active development. At this stage, Claude may not always incorporate imported memories successfully.

**Fix:** Add the missing information yourself as an edit. The path depends on which Settings layout you see.

- In the updated layout, go to Settings > Your Claude, select "Open" or "Manage" next to Claude's memory, and enter the information as an edit.
- In the older layout, go to Settings > Capabilities, click "View and manage memory," and enter the information as an edit there.